Tomasz runs IT for a chain of bicycle shops. He has assembled instructions, repositories and credentials for Claude and wants them usable in all of the company's Slack channels, without repeating the work channel by channel.

In Anthropic's beta Claude Tag API, that collection is a Bundle, and Attach Bundle connects it to a Slack channel or a Slack workspace:

```http
POST /v1/organizations/claude_tag/bundles/{bundle_id}/targets
```

Attaching to the workspace suits his goal, because a Bundle attached to a workspace can be used in the workspace and in every channel in it.

Two conditions apply. The channel or workspace must already be set up, since attaching never sets a channel up. A group direct message takes no Bundle at all, so if Tomasz tries one for the shop managers' private chat, the request returns 400.